Henrik wrote a Model Context Protocol (MCP) server that drafts meeting summaries. Whenever it requests a completion from the client's model, it also asks the client to add context from every connected server, hoping for richer drafts. He wonders whether that setting is safe to depend on.

The setting is `includeContext` in `sampling/createMessage`. SEP-1577, an MCP proposal created on 2025-09-30, soft-deprecated every value other than `"none"`. It fenced `"thisServer"` and `"allServers"` behind a client capability, `sampling.context`, and said servers SHOULD avoid both values because they may be removed in future spec releases.

Henrik's server uses `"allServers"`, so the fix is to switch to `"none"`; moving to `"thisServer"` carries the same risk. SEP-1577 does not reflect changes made after finalization, so the current MCP specification and changelog show where these values stand now.